A chief financial officer wants to look over proposed ledger consolidations in a browser rather than scroll through a chat. The `tres-rollup-rules` skill in the TRES Finance plugin for Claude Code writes its rollup rule proposals to a standalone `.html` file in the working directory, for example `rollup-rules-proposal.html`, and tells the user the path so the file can be opened. Claude builds it from `references/proposal-html-template.html` verbatim, copying the CSS and skeleton as they are and replacing only the `<!-- PLACEHOLDER -->` comments with data rows. It does not regenerate the CSS or layout. The skill also keeps the report compact, targeting under 4000 tokens of body.